**Async tools: the author of a late-results message**

Async tools on the Claude Messages API allow Claude to end its turn while a call is still running. The application then delivers the outcome in a new `user` message, which may hold nothing except late results. Despite its role, that message is written by the application. A risky call in Claude's next response, such as a payment or deploy, has therefore received no approval from the user through it.